The file plugins/hookify/commands/hookify.md in anthropics/claude-plugins-official defines the hookify plugin's `/hookify` command. Its frontmatter allows seven tools:

```
allowed-tools: ["Read", "Write", "AskUserQuestion", "Task", "Grep", "TodoWrite", "Skill"]
```

The first instruction in the command's body tells Claude to load the `hookify:writing-rules` skill using the Skill tool, so that it understands the format and syntax of rule files.